Live sharing is a beta feature of Claude Data, the Anthropic product previously named Claude Dashboards. When colleagues open a shared dashboard, live sharing shows them up-to-date numbers, even if they lack access to the data connectors behind it. Their view is limited: they see the results of the queries the sharer has approved, and they cannot run other queries with the sharer's access.